**Is there an attachments property for documents and pictures?**

*I keep looking on the request object for somewhere separate to put images and files. Where do they go when calling Claude from C#?*

Into the user message itself. A `UserMessageParam` in the Claude API's C# SDK holds a `List<ContentBlockParam>` as its `Content`, and each piece of the message is one content block in that list: `TextBlockParam` for text, `ImageBlockParam` for an image, `DocumentBlockParam` for a document, and `SearchResultBlockParam` for a search result.

```csharp
new UserMessageParam
{
    Content = new List<ContentBlockParam>
    {
        new DocumentBlockParam { Source = new PlainTextSource("Sales rose in May."), Title = "Notes" },
        new TextBlockParam { Text = "When did sales rise?" },
    },
},
```

Image and search result blocks are added to the list in the same manner. Spell out `new List<ContentBlockParam>`, since a bare `[...]` assigned to the message's `Content` is error CS9174.